**What can this sandbox config actually reach?** *I'm reviewing a teammate's pull request for a Claude agent:*

```hcl
resource "anthropic_beta_environment" "sandbox" {
  name = "quickstart"

  config = {
    cloud = {
      networking = {
        limited = {
          allow_package_managers = true
        }
      }
    }
  }
}
```

It can reach package registries and code hosts, and nothing else. In the Anthropic Terraform provider (beta), `anthropic_beta_environment` describes the isolated cloud container in which a Claude Managed Agents agent runs its tools, and the network rules sit under `config.cloud.networking`.

Check the agent's tools in the same review. Limited networking also applies to web search and web fetch. This block sets no `allowed_hosts`, so an agent using the environment would get no search results and no pages from those two tools.